**Skills in the Wealthbox plugin for Claude**

The Wealthbox plugin for Claude, which provides advisor workflows for Wealthbox CRM, includes five skills:

- `document-recommendation-suitability`
- `identify-clients-affected-by-change`
- `manage-client-service-request`
- `orchestrate-onboarding-data`
- `prepare-client-meeting`

In that order, they cover recommendation and suitability records, the clients touched by an external change, tracked service requests, onboarding data, and briefings for meetings with clients or prospects.